**Three organizations, one HIPAA-ready. How many times do we accept the ZDR terms?**

*All of them serve Claude to our customers.*

The count depends on whether they're linked in Anthropic's Verification Portal. With no links, an admin accepts the end-customer zero data retention (ZDR) terms in each organization you offer ZDR from.

With links, the admin accepts once, in an organization on the Claude API. That acceptance covers every linked organization set to **Customer use**, except HIPAA-ready ones, so your HIPAA-ready organization isn't covered by it.

Linking is done at https://portal.anthropic.com/linked-accounts. Decide first whether the organizations should stay separate and check for reasons to wait, because you can't undo a link yourself.